**Questions and answers on the Claude Messages API's browser reading tools**

*`read_network` returned nothing. Was the tab idle?*
That conclusion is unsafe for a tab that existed before the driver attached to it, because an empty result in that case does not mean no traffic occurred. The tool, whose input type is `BrowserReadNetworkInput`, covers the requests recorded since the attach and since the last read.

*What does a `read_network` entry contain?*
Each entry takes one line and describes a network request by method, URL, status, MIME type and timing.

*Which tab does a call act on?*
For `read_network` and for `screenshot`, the only input is `tab_id`. It is optional, its type is string or null, and omitting it selects the active tab. Supplying it directs the call to the tab it names.

*How large can a `read_page` result be?*
The accessibility tree that `read_page` returns is limited to 50,000 characters. If the limit is exceeded, the remedy is a narrower read. One option is `ref`, an element reference that restricts the read to a subtree. The other is a smaller `depth`, the input that sets the maximum tree depth.

*Where are a tool's config overrides defined?*
The API defines override objects tool by tool. For `read_page` the object is `BrowserReadPageConfig`, for `screenshot` it is `BrowserScreenshotConfig`, and for `right_click` it is `BrowserRightClickConfig`.